**Right-to-left text in a Claude Code mod**

When a Claude Code mod has to display text that reads from right to left, it needs rows that follow that direction and line up against the right edge. Version 2.1.300, released October 14, 2026, provided that behavior on Windows and in the terminal inside VS Code. The mod author gets it through a prop on the mod's `Text` element, and the prop is called `dir`.